**The "All connectors" grant and connector defaults in Claude Enterprise**

"All connectors" is the row in a Claude Enterprise custom role that sets a permission level across the organization's connectors. When connector permissions are enabled, each existing custom role is seeded with this grant at "Always allow," so members' access doesn't change at that moment, and admins narrow access from there. A newly created role has a different default, "Needs approval" on every connector. The create-role flow steps through the Connectors tab, so that default is visible before saving.